`gen_ai.response.time_to_first_chunk` is a `double` attribute on the `anthropic.messages.create` OpenTelemetry span that the Claude API and the Anthropic SDK emit for a Messages API request. It gives the seconds to the stream's first `content_block_delta` event, if the stream has one, and it appears only on a streaming response's spans. The related boolean `gen_ai.request.stream` is `true` when the request sets `stream: true`, and it is absent otherwise.